**Are "adaptive thinking" and "extended thinking" two names for one Claude feature?**

They are different modes. Extended thinking is the manual mode of earlier Claude models, controlled with `budget_tokens`. With adaptive thinking, the model itself decides how much to think, and you steer that decision through effort instead of a manual token budget. Among Claude Opus 5 and the current lineup, all five models use the adaptive kind, with one distinction. Claude Opus 5 and Claude Haiku 5.5 have adaptive thinking. On Claude Fable 5.2, Claude Opus 5.6 and Claude Sonnet 5.6, adaptive thinking is always on.